**We listed both `x_team_id` and `x-team-id` as custom inference headers. Will that matter when self-hosted Claude Managed Agents goes from 0.18.0 to 0.20.0?**

Yes, it will stop the server from starting. Release 0.20.0 reads an underscore in an `inference.headers` name as a hyphen, which 0.18.0 doesn't do. Your two entries therefore become the same name, and 0.20.0 doesn't start with a repeated header name. Keep one and remove the other.

While you're in there, look for names that turn into reserved ones after the conversion, because a reserved name also blocks startup. `x_api_key` is an example: it becomes `x-api-key`, which is reserved, so delete it. Make these edits in the new release's files.